Claude for Google Workspace, Anthropic's add-on announced in public beta on October 6, 2026, opens Claude in a sidebar next to the file being worked on. From there Claude can read the open doc, sheet, or deck, see which text, cells, or slides the user has selected, and make changes directly in the file. The user does not need to switch between apps or browser tabs.